While setting up the Claude desk pet, a computer science student hits two problems. One passage in the protocol documentation confuses him, and the device crashes as soon as it starts. He has worked out fixes for both and wonders whether Anthropic's repository would want them.

Both fit what anthropics/claude-desktop-buddy says it will take. Its CONTRIBUTING.md lists two kinds of contributions:

- Corrections to `REFERENCE.md`, the document describing the BLE protocol, if the protocol docs are wrong or unclear.
- Fixes for bugs that make the reference not work as a reference, meaning it doesn't pair, doesn't render or crashes on boot.

His documentation fix belongs to the first kind and his boot crash fix to the second. The list is short because the repository is a reference implementation, a worked example of one device, and isn't an actively maintained project.